Each request in a Claude API Message Batch needs a label that tells it apart from the other requests in that batch. The developer chooses this label, and it takes the form of a string. Uniqueness is required within the Message Batch: if one request is labeled `request-1`, no other request in the same batch may use `request-1`. The field that holds this developer-provided ID is called `custom_id`.